**I have a shell on my EC2 instance. Can I try the Claude federation exchange without any SDK code?**

Yes. From inside the workload, use the `aws` CLI to get an STS identity token and `curl` to exchange it at the Claude API's token endpoint. This exercises your Workload Identity Federation setup directly:

```bash
JWT=$(aws sts get-web-identity-token \
  --region us-east-1 \
  --audience "https://api.anthropic.com" \
  --signing-algorithm RS256 \
  --duration-seconds 300 \
  --query WebIdentityToken --output text)

curl -sS https://api.anthropic.com/v1/oauth/token \
  -H "content-type: application/json" \
  -d @- <<JSON
{
  "grant_type": "urn:ietf:params:oauth:grant-type:jwt-bearer",
  "assertion": "$JWT",
  "federation_rule_id": "fdrl_...",
  "organization_id": "00000000-0000-0000-0000-000000000000",
  "service_account_id": "svac_...",
  "workspace_id": "wrkspc_..."
}
JSON
```

The STS token travels in `assertion`, and the body is JSON. Replace the four placeholder IDs with those of your federation rule, organization, service account and workspace. A good exchange returns an `access_token` starting with `sk-ant-oat01-`.